Winning on a local eval does not send a lower-cost Claude API setup straight to users. The eval result settles which changes stay and which are rolled back, and that decision is made locally. Next, the chosen setup is exercised on real, live requests ahead of the production switch, and the eval is left running after the switch as well. That live trial is called a shadow-run. Treat it as a separate spending decision, because the production bill is about twice its normal size while the trial is active.